A product manager for a construction-scheduling assistant files a ticket titled "Too many tools, accuracy at risk" and asks the team to hide most of the 300 tool definitions in order to improve answers.

Hiding them is worthwhile, but the ticket names the wrong benefit. On the Claude API, extra tools can be marked `defer_loading` behind tool search, which loads a definition only when needed. Anthropic compared that setup with loading everything, at up to 502 tools, on an earlier model. Accuracy fell in the same range either way, and that model never called a wrong tool.

What differed was the price: $1.02 per run with all 502 definitions loaded against $0.56 with tool search. At that scale, the team should describe deferral as a cost saving and not count on it to fix wrong answers.